**Two free keys, one for parks and one for forecasts**

Calling the National Park Service and Windy APIs takes two keys, and neither costs anything to obtain. The National Park Service sends its key by email instantly, and Windy offers one on the free tier of its point-forecast product. After copying the template with `cp .env.example .env`, you fill them in as `NATIONAL_PARK_SERVICE_API_KEY` and `WINDY_API_KEY`. That pair is what Anthropic's road trip planner, a Claude Managed Agents quickstart that plans trips around US national parks, requires from outside vendors.